**Protecting members' history from a later deletion schedule**

Members of a Claude Enterprise organization build up chats and projects over time, and that history can be lost if the organization tightens its deletion schedule after rollout. Work that was safe under a longer period is erased once a shorter one takes its place, with no way to recover it. The safeguard is timing: settle the organization-wide retention window a single time, ahead of members piling up work.